Dmitri, a systems administrator at a university research lab, built a careful list of approved tools for Claude Code. Then a postdoc showed him a claude.ai connector working in a local session of the desktop app, even though it wasn't on the list.

The `allowedMcpServers` allowlist, which filters the MCP servers Claude Code may load, has known gaps. First, some servers skip the allowlist check altogether, including every server an organization provides through the `managedMcpServers` setting and some built-in ones. Second, it doesn't filter claude.ai connectors in the desktop app's local and SSH sessions, which explains what the postdoc saw. Third, in cloud sessions a connector may be reached at a different URL, so a `serverUrl` entry written for its usual address can fail to match. Dmitri should not treat the allowlist as covering those cases.